Client and server each identify themselves throughout an example elicitation exchange (a server asking the user to confirm a booking) in Model Context Protocol (MCP) version 2026-07-28. Every result names the server:

```json
"_meta": {
  "io.modelcontextprotocol/serverInfo": {
    "name": "travel-server",
    "version": "1.0.0"
  }
}
```

Every `tools/call` request, in turn, gives the client's `name` and `version` under `"io.modelcontextprotocol/clientInfo"`, states `"io.modelcontextprotocol/protocolVersion": "2026-07-28"`, and sets `"io.modelcontextprotocol/clientCapabilities"` to `{ "elicitation": {} }`. These three request entries live in `params._meta`.